# Code review: a script that uploads a marketplace archive for validation

A Claude Enterprise administrator submitted this script. It calls the Claude API's Validate Plugin Marketplace Archive endpoint, which checks whether a zipped plugin marketplace would synchronize into claude.ai. The Plugins API behind it is unavailable to Claude Platform (Claude Console) organizations and to organizations with HIPAA readiness enabled.

```bash
# Draft with defects
curl https://api.anthropic.com/v1/organizations/plugin_marketplaces/validate_archive \
    -H "Authorization: Bearer $ANTHROPIC_API_KEY" \
    -F 'archive=/path/to/archive'
```

**The upload is not a file.** The field name `archive` is right, but curl needs the `@` to attach the `.zip` itself. Without it, curl sends the path as text, and the endpoint answers a part with no filename with a 400. The request is `multipart/form-data`.

**The version header is missing.** A request that leaves out the optional `anthropic-beta: ce-plugins-2026-09-01` header must send `anthropic-version`. Add `anthropic-version: 2026-10-21`.

**The credential line is fine.** `Authorization: Bearer $ANTHROPIC_API_KEY` passes the key. Confirm that it is an Admin API key with `read:plugins` or `write:plugins`, since `read:org_audit` and `read:compliance_org_data` do not grant access.

**Errors go unread.** The endpoint has two codes of its own, `unsupported_charset` with status 400 and `sandbox_egress_restricted` with status 403. Each arrives in the body as the value of `error.details.error_code`, so log that path.

The corrected version follows:

```bash
curl https://api.anthropic.com/v1/organizations/plugin_marketplaces/validate_archive \
    -H 'Content-Type: multipart/form-data' \
    -H 'anthropic-version: 2026-10-21' \
    -H "Authorization: Bearer $ANTHROPIC_API_KEY" \
    -F 'archive=@/path/to/archive' > response.json

jq '.valid, .error.details.error_code' response.json
```

If the script runs in a loop, keep it within 10 requests per minute per organization, a limit that archive validation and repository validation share.